A vendor of a Claude-powered translation service has Legacy zero data retention (Legacy ZDR) across the whole organization that carries its customers' traffic. It is about to create a separate organization for its own staff and expects the retention setting to carry over no matter how the steps are ordered.

Order decides the outcome. With Enterprise Frontier Safeguards (EFS), in beta on Claude Platform, that staff organization is the internal organization. Legacy ZDR held for the whole customer-traffic organization is copied to a new internal organization only if the company accepts the EFS terms before creating it.

The vendor should accept the EFS terms first and create the internal organization second. Creating the organization before accepting the terms fails the condition, and Legacy ZDR isn't copied to it.